A data engineer named Hana set up several add-ons on the claude.ai website last week, and now she is about to rebuild the same setup by hand in her terminal. That second round of work isn't needed. Each Claude plugin, which is a package of skills, MCP connectors, commands and agents, is saved to the account when it's added in claude.ai or the Claude desktop app. It is then available in Cowork and Claude Code without another install.

In Claude Code, the plugins Hana can manage from the command line include these ones synced from her Claude account. "Install plugins" in the Claude Code docs explains how to manage them there. If a plugin she added on the website doesn't show up in Claude Code where she expects it, "Synced plugins" is the topic that covers the problem.